**Quickest way to see where one renewal stands without leaving Slack?**

Name the account in a message to Claude Tag, posted in the account or deal channel, and list what you want to know:

```text
@Claude what's the state of the Acme renewal? Last activity, open items, and who owns the next step.
```

For the account you named, the reply lists the last activity, the open items, and the owner of the next step. Claude pulls from the connected CRM and the channel discussion, and posts the result in that thread. Swap "Acme" for your own customer. The channel needs a Go-to-market connection such as Salesforce, HubSpot or Gong, which is what pulls the account and deal records.